Computer use and the advisor tool are the two tool configurations that may need edits in an upgrade from Claude Fable 5.1 to Claude Fable 5.2. For computer use, replace `computer_20251124` with `computer_toolset_20260801` on every platform except Amazon Bedrock; elsewhere the old tool returns a 400 error. For the advisor tool, when Claude Fable 5.2 is the executor (the model using the tool), set the advisor's `model` to `claude-fable-5-2` or `claude-mythos-5-2`. Claude Mythos 5.2 is limited to organizations verified through Anthropic's verification programs.